**Q: I've used Claude Code for a while and assumed `--setting-sources` had nothing to do with `--add-dir` folders. Is that right? A plugin enabled in an added directory isn't being picked up.**

The two interact. `--setting-sources` chooses which setting sources a session loads, and Claude Code reads an `enabledPlugins` value of `true` from an added directory's file only when that file's sources are on:

| File in the added directory | Sources needed |
| :- | :- |
| `.claude/settings.json` | `project` |
| `.claude/settings.local.json` | `project` and `local` |

In the CLI, `user`, `project`, and `local` are all on by default, so check whether your launch command narrows the list. On v2.1.319 or later, an interactive terminal session also skips those `true` entries until you save trust for the directory.